Your agreement with Anthropic is what governs the beta program that lets a workspace's Sealed Safety Data be kept in your own cloud bucket. That agreement can include the Service Specific Terms (https://www.anthropic.com/legal/service-specific-terms), the Commercial Terms of Service (https://www.anthropic.com/legal/commercial-terms), and the Internal use only terms. The program offered under these terms is Enterprise Frontier Safeguards, abbreviated EFS, and the bucket feature within it is called customer-owned storage.